**Q: Lowering effort puts a ceiling on how many tokens Claude can spend, correct?**

No. Lydia Hallie's July 7, 2026 article "Choosing a Claude model and effort level in Claude Code" says effort shapes token consumption but doesn't limit it. The effort level sets how far Claude is willing to go, not how far it must go to finish.

The only hard cap is `max_tokens`, which truncates a response mid-stream when hit. Hallie calls it a blunt instrument, mostly relevant to API developers. She finds softer controls more helpful, such as task budgets or asking Claude in your prompt to keep it brief. These act as guidance the model is trained to follow rather than a wall: it looks to conclude its tasks when it gets near the limit.